A developer adapting an acquisition-profile workflow for her firm wants to inspect the raw data behind a finished document. Where does each lookup's result end up?

In the S&P Global plugin's tear-sheet skill, from Anthropic's financial-services repository, the Corp Dev (corporate development) reference tells Claude to write query results immediately to intermediate files:

```
/tmp/tear-sheet/company-profile.txt
/tmp/tear-sheet/financials.csv
/tmp/tear-sheet/segments.csv
/tmp/tear-sheet/relationships.txt
/tmp/tear-sheet/valuation.csv
/tmp/tear-sheet/peer-comps.csv
```

The financials file holds raw values. The valuation query produces two files: the company's own multiples go to `valuation.csv` and peer data goes to `peer-comps.csv`. Two exceptions explain files she may not find. `segments.csv` is skipped if no segment data is returned. Ownership data has no file of its own and goes into `company-profile.txt` if it is available.